At an insurance firm with negotiated rates, developers keep reporting Claude Code session costs that the platform administrator knows are based on the wrong prices. Her workaround is a wiki page telling everyone to adjust the number by hand.

A `modelPricing` table removes that step. By default, Claude Code computes the dollar figure in `/usage` locally from token counts at list price. An administrator can set a `modelPricing` table in the organization's Claude Code managed settings, and the figure then uses the organization's contracted rates.

To confirm that it works, a developer runs `/usage` and reads the **Session** block. While a table is in effect, the `Estimated cost` line carries this note:

```text
at your organization's configured rates
```

The figure is still an estimate even with the table in place, so she should not present it as authoritative billing.